The article lifecycle defined by the `/kb-article` skill, part of the customer-support plugin in Anthropic's knowledge-work-plugins repository, has five stages. Draft means the article is written and needs review. Published means it is live and available to customers. Needs update means it has been flagged for revision because of a product change, feedback or age. Archived means it is no longer relevant but is preserved for reference. Retired means it has been removed from the knowledge base.